**Q: We call Claude from a .NET service through a provider that doesn't do server-side fallbacks. A teammate says that means we get no fallback at all when the model refuses. Is that right for the C# SDK?**

Not since version 12.28.0 of the Anthropic C# SDK, released on 2026-06-09. That release brought two related things. On the API side, it added support for `claude-mythos-5` and `claude-fable-5`, together with support for server-side fallbacks on refusal. On the client side, it added fallbacks middleware meant for API providers that do not support server-side fallbacks, which is your situation. Your teammate's claim overlooks that middleware. Check that your service references 12.28.0 or a later version, because older releases came before both kinds of fallback support.